Verifying a newly saved Claude API OpenTelemetry destination takes two checks, one on each end. In the Claude Console, a message tells you that the destination received a test span, or explains how delivery failed. In your observability platform, you confirm that the `anthropic.test` span arrived. Both checks begin with **Send test**, found on the destination's page that opens after saving.